**Old chats after deleting an upgraded project**

*We upgraded a classic project to the new projects experience in Claude Enterprise. If I now delete the new project with the Compliance API, what happens to the chats from the classic days?*

Those chats can continue in sessions in the cloud, and the upgrade moves most of the owner's sessions in the classic project to the new one. Delete project can delete some of those sessions. A chat that loses its session stays, and Get chat messages still returns its messages. It can be impaired, though: it can stop taking new messages, and it can lose content that only its session held. If you want the chat itself removed, call Delete chat on it.